**Worked example: how a proposed rule is handled after regulatory-legal setup**

Suppose a lawyer runs `/regulatory-legal:cold-start-interview`, the setup skill of the regulatory-legal plugin in Anthropic's claude-for-legal repository, and puts a US federal agency on the watchlist of monitored regulators. Three parts of the setup determine what happens to a proposed rule (NPRM) from that agency.

*The feed.* Because the agency is federal, the skill's default is the Federal Register API at federalregister.gov/api, which it describes as the stable primary source for US federal agencies. Its structured data covers agency, document type, effective date and comment deadlines.

*The urgency.* An NPRM with an open comment period is one of eight examples the lawyer sorts into immediate, weekly digest or not at all. The others are a final rule, in-sector enforcement, out-of-sector enforcement for something the company does, a commissioner's speech signaling priorities, an agency blog post, a settlement with no admission of wrongdoing, and new non-binding, sub-regulatory guidance. The template for the `## Materiality threshold` section of the practice profile (the configuration the interview writes) puts proposed rules in "Review-worthy," the weekly digest, alongside new guidance and related out-of-sector enforcement. "Always material" triggers an immediate alert for final rules from specified regulators, in-sector enforcement and anything mentioning the company. "FYI," a monthly roundup or nothing, holds speeches, blog posts, academic commentary and settlements with no novel theory.

*The deadline.* The plugin logs the comment deadline automatically for an NPRM from the watchlist. This feeds `/regulatory-legal:comments`, a calendar that logs deadlines and surfaces decisions when a comment window opens. The interview asks whether the lawyer wants such rules flagged for a decision on filing a comment. A yes enables the comment-tracker and records a default owner for comment decisions in the config.